**Why a quiet session still reports `running`**

A Claude Managed Agents session (beta) can show no thread activity and still report `running`. The cause can be a dynamic workflow run, the multi-thread job an agent starts for work with many pieces. So long as that run is running, the session counts as running too. The hold lifts when all open runs have gone idle, which happens when the budget is reached (`budget_reached`) or can follow an interrupt, and the session can then report `idle`. Before that point, the only `session.status_idle` a client can receive carries `requires_action`, meaning that every thread has stopped working and one needs a client response.